Long-horizon agentic work and demanding reasoning got a new model on November 9, 2026, reachable through Claude in Microsoft Foundry, both Claude Models on Google Cloud offerings (Google managed and Anthropic managed), Claude Platform on AWS, Amazon Bedrock (`bedrock-runtime`), and the Claude API. One million input tokens cost $8 USD, and one million output tokens cost $40 USD. Retention of data for 30 days was required, and zero data retention needed express authorization from Anthropic. The model was Claude Fable 5.2, `claude-fable-5-2`.